# Decision Guide: Which Customer Support Plugin Command to Use

Anthropic's Customer Support plugin has five slash commands: `/triage`, `/research`, `/draft-response`, `/escalate` and `/kb-article`. Its README presents the plugin as turning Claude into a customer support co-pilot. Choose a command by asking what the issue needs next.

**A ticket has arrived and needs sorting.** Run `/triage`. It takes a support ticket or customer issue and returns structured categorization, a priority assessment and a recommendation on where to route it.

**A customer has asked something you cannot yet answer.** Run `/research`. It investigates a customer question or topic across multiple sources and synthesizes what it finds, with confidence scoring. In the README's illustrative example, it searches docs, the knowledge base, previous conversations and web sources, then gives an answer with a confidence level and source attribution.

**The customer is waiting for a reply.** Run `/draft-response`. The result is a professional customer-facing draft fitted to the situation, the urgency and the communication channel.

**The problem has to go to another team.** Run `/escalate`. It builds an escalation for engineering, product or leadership that carries full context, reproduction steps and business impact.

**The issue is resolved and could come up again.** Run `/kb-article`. It turns a resolved issue into a draft knowledge base article, with the aim of lowering future ticket volume. The README's illustration yields a search-optimized how-to article containing prerequisites, step-by-step instructions, verification steps and common issues.

Audience separates `/draft-response` from `/escalate`: the first writes to the customer, and the second writes to engineering, product or leadership.